**Version reference: how a Claude Code session ends up in auto mode**

In auto mode, a classifier model reviews Claude's actions in place of a person. In Manual mode (config value `default`), Claude Code asks before most actions. Several routes into auto mode depend on the installed version.

| Version | Applies to | Behavior |
| :- | :- | :- |
| v2.1.247 or later | CLI sessions in Manual or `acceptEdits` with auto mode available | Bash permission prompts include **Yes, and switch to auto mode** |
| v2.1.285 through v2.1.325 | Eligible sessions in organizations with the HIPAA configuration applied | Start in Manual by default |
| Before v2.1.302 | `claude -p` and Agent SDK runs that didn't fetch feature flags | Could start in auto mode |
| v2.1.302 or later | `claude -p` and Agent SDK runs with no mode set | Start in Manual |
| v2.1.326 or later | Terminal and VS Code sessions with the HIPAA configuration applied | Start in auto mode by default |

**On the prompt option.** Choosing it does two things at once: the command is approved and the session moves to auto mode. PowerShell tool prompts lack it. So do prompts that an `ask` rule or a hook forces, since those would keep appearing after the switch.

**On feature flags.** Examples of runs that didn't fetch them include those on a third-party provider and those with `DISABLE_TELEMETRY`.

**On removing auto mode.** An organization's `permissions.defaultMode` in managed settings only fixes where terminal sessions begin, and developers remain free to switch to auto afterward. An administrator who wants the mode gone sets `permissions.disableAutoMode` to `"disable"` in managed settings.